**`checkout` on a `github_repository` resource (Claude Managed Agents)**

`checkout` selects which revision of a GitHub repository a session works with. It belongs to a `github_repository` entry in the `resources` array of a CreateSession request in Claude Managed Agents (beta). Two shapes are accepted: `{type: "branch", name: "..."}` and `{type: "commit", sha: "..."}`. When `checkout` is omitted, the repository's default branch is used.

```json
{
  "type": "github_repository",
  "url": "https://github.com/owner/repo",
  "authorization_token": "ghp_...",
  "checkout": { "type": "branch", "name": "main" }
}
```